**Three clients, three clouds, one model**

A consultancy builds a warehouse shift-scheduling assistant on Claude Sonnet 5. One client buys everything through AWS, another through Google Cloud, and a third through Microsoft. The lead developer assumes she will need a different model for each.

She can keep the same one. Claude Sonnet 5, a legacy model whose status is still active, is available on seven platforms:

- Claude API
- Amazon Bedrock
- Amazon Bedrock (bedrock-runtime)
- Claude Platform on AWS
- Claude Models on Google Cloud (Google managed)
- Claude Models on Google Cloud (Anthropic managed)
- Microsoft Foundry

The AWS client therefore has three options, the Google Cloud client two, and the Microsoft client one. The model ID is `claude-sonnet-5` everywhere except the two Amazon Bedrock platforms, which use `anthropic.claude-sonnet-5` and, on bedrock-runtime, `global.anthropic.claude-sonnet-5`.